"Your organization has disabled API key authentication" in Claude Code (v2.1.169 or later) is fixed by removing the key source that the message names. If it names `ANTHROPIC_API_KEY`, unset the variable in the current shell, remove it from your shell profile or `.env` file, and relaunch. On macOS or Linux:

```bash
unset ANTHROPIC_API_KEY
claude
```

If it names `apiKeyHelper`, remove that setting from `settings.json`. Then run `/login` to sign in with your claude.ai account, and run `/status` to confirm that the active credential is your subscription rather than an API key.